"Does this affect us?" asks a developer at a bike-rental company. Their booking assistant runs on Claude Haiku 5.5, saves each customer's chat in a database, and sends the saved history back when the customer returns days later. A colleague mentioned that the model's reasoning is tied to an account.

The rule concerns thinking blocks, the `thinking` content that Claude Haiku 5.5 can include in its responses. They work only in the account that produced them or in a linked account. The restriction matters in one case only: stored conversations that are replayed through a different account. If the booking assistant saves and resumes chats through a single account, the account rule asks nothing of it.

Should the company later route traffic through a second account, it can record the originating account alongside each saved chat and replay every conversation through the account that produced it.